Three partners in a new bicycle repair shop each have a different starting point for their website. One has bookmarked a page she likes, another has only a picture saved on his phone, and the third has already drafted a look in Claude Design. They wonder which of these can actually be turned into a site.

All three can, with WeInc's Copy Any Design plugin for Claude. The plugin accepts a link to any public page, a screenshot or a mock-up, and WeInc rebuilds that design for the user's business. Designs made in Claude Design can be brought in too, from their shared link. So the first partner pastes her link, provided that the page is public. The second shares his picture and can ask, in the words of WeInc's example, "Screenshot to website". The third supplies the shared link of the Claude Design draft.